An IT administrator at a regional hospital supplier has been asked to roll out an AI assistant in the company's spreadsheet, slide, document and email apps. He wants to know how many things he has to install and where to do it.

For Claude for Microsoft 365, the answer is two listings on Microsoft AppSource, where the add-ins are offered. One AppSource listing covers Claude for Excel, PowerPoint and Word together. A separate listing adds Claude for Outlook, which Anthropic announced as a beta. The administrator can deploy both from the Microsoft admin center. If he deployed only the first listing, staff would have Claude in three apps, so he needs the second one to include Outlook.